A community radio station's volunteer copied the playlist-report agent's standing instructions into the file that schedules it, assuming that the text under the frontmatter plays the same role in both files.

It does not. In Claude Managed Agents definition files applied with `ant apply`, the Markdown body depends on the file kind:

- In `agents/<name>.md`, the body is the agent's system prompt.
- In `deployments/<name>.md`, the body becomes a `user.message` kickoff, the message that starts each scheduled run.

So the standing instructions stay in `agents/playlist-report.md`, and `deployments/playlist-report.md` carries the request itself, such as "Compile last week's playlist report." That file's frontmatter holds `schedule`, `async_tools` and the rest of the create body.

An Outcome kickoff is written differently: `initial_events` goes in the deployment's frontmatter and the body stays empty. A deployment file uses either the body or `initial_events`, not both.